The RAG (Retrieval Augmented Generation) prompt in the Claude Cookbook's Text to SQL guide (September 23, 2024) pairs retrieved schema columns with few-shot chain-of-thought prompting, meaning worked examples that show reasoning before the answer. Retrieved columns sit in `<schema>` tags, the examples in `<examples>` tags and the user's question in `<query>` tags. The prompt closes by telling Claude where to put its reasoning and its SQL:

```
Within <thought_process> tags, explain your thought process for creating the SQL query.
Then, within <sql> tags, provide your output SQL query.
```